**Choosing your own project directory name in Claude Code**

A host application that embeds Claude Code and hands each session its own config directory may prefer a fixed folder name for transcripts and auto memory over the default one, which is built from the full working directory path. From Claude Code v2.1.234 onward, this takes two environment variables set together: `CLAUDE_CONFIG_DIR` for the config directory and `CLAUDE_CODE_PROJECT_DIR_NAME` for the chosen name.